**Q: Fairly new to all this. I have an API key and I want to use Claude Code, but I'm not sure how keys are supposed to be handled. Is there a standard mechanism?**

API keys in Claude Code can be managed through environment variables. An API key is a credential that identifies you to an API, and an environment variable is a named value that your system or shell makes available to the programs that you run. Claude Code is how you use Claude in your terminal to write, review, and ship code. The Claude Help Center article on handling keys this way is "Manage API key environment variables in Claude Code."